Four days after questions went to a customer, Greta, an estimator at a valve maker, gets a reply that reads only "1 yes, 2 rev C, 3 still checking." She opens a new chat and needs each reply tied to the right question.

The customer-inquiry-intake skill in the Claude for Manufacturing plugin prepares for this when it drafts the questions. It keeps the email word for word, numbered as sent, in the `open_questions` field of the intake form, the record that holds the extracted request. A later chat can then match each answer to its question without guessing.

Estimators sometimes edit a draft. If Greta says she changed the email before sending it, her version is the one stored in `open_questions`.